**The privacy mod in Claude Code: purpose and method**

A mod is a Claude Code plugin whose behaviour lives in a hooks module. The privacy mod, whose code is in `mods/privacy` of the anthropics/claude-code repository, deals with two email addresses that the model can see. The context hands the model the signed-in account's address so that it can identify the user, and tool output shows it git's address. The mod keeps either one from going out as a client's identity, and it also says who reads the account's address through `$.session.identity()`.

The work is done in a `tool.check` hook, which reads each tool call. For the account's address, the test is two word matches over the whole text: one for the address, in any letter case or percent-encoded, and one for a word that declares who is calling, such as `User-Agent`. There is no parser, on purpose, because that keeps the test simple.

The mod accepts false refusals as the cost of that simplicity. A call that sets a User-Agent and sends the address somewhere else is refused. So is `git log --author=<address> --grep=sec.gov`, which only mentions a word beside the account's address, and so is a file written with a sign-off line and the word User-Agent.

A refusal raises no prompt, whoever is there and whatever the permission mode. Neither a saved allow rule nor auto mode's classifier clears it. The `REFUSAL` message tells the model to use a generic client name, and to ask the person if a site needs a real contact.